When Claude Code refuses to launch on a computer that has lost its route to Anthropic, one cause is that the developer is signed in to an organization that manages Claude Code centrally. Each launch has to fetch that organization's current settings from Anthropic, and without that contact the start doesn't happen. The requirement lasts as long as the developer stays signed in from Claude Code to an organization administered through the Enterprise Admin Console.